The "Confidence Scores" table in the guideline template of Brand Voice, Tribe AI's plugin for Claude Cowork, rates five parts of the generated brand guidelines as High, Medium or Low. The five rows are Voice Attributes, Messaging Framework, Tone Matrix, Terminology and Language Patterns. Beside each rating, the table gives the basis for it and the number of sources behind it. The header and first row look like this:

```
| Section | Confidence | Basis | Sources |
|---|---|---|---|
| Voice Attributes | [H/M/L] | [why] | [N sources] |
```